SECURITY.md, the security policy of the anthropics/claude-ai-mcp GitHub repository, places issues with the MCP protocol specification out of scope. MCP is the Model Context Protocol, and the repository concerns its integration in Claude.ai. For a problem in the specification itself, the policy points to a different repository, modelcontextprotocol/specification, located at https://github.com/modelcontextprotocol/specification, as the place to send the report.